HIPAA readiness and Enterprise Frontier Safeguards (EFS, in beta on Claude Platform on AWS) exclude each other within an organization. If HIPAA readiness is already on, the organization can't get EFS. Starting from the other side leads to the same conflict. EFS access requires Anthropic to hold a record that the organization doesn't process protected health information (PHI), and that record rules out HIPAA readiness for the organization.